Search results consume tokens once they enter the context window, so trimming them first is useful. On Claude 4.6 and later models (including Fable and Mythos), the Claude API's web search and web fetch tools dated `_20260209` or later let Claude write code and run it to filter the results at that earlier stage, which improves both accuracy and token efficiency. This behavior is called dynamic filtering.